Using your own authorization service rules out risk detection in self-hosted Claude Managed Agents, so sessions on that server can't be checked for risky acts. The same holds for a server configured for several tenants and for one that rejects calls without a workspace. A fourth setup is easier to miss, because the **Risk detection** page shows up while each check ends in an immediate failure. That happens when `inference.provider` has the value `gateway`.